The `bot_authors` list in `.claude/skills/steward/SKILL.md` names the bots whose pull requests Claude's PR Steward can work on in a github.com repository. It holds up to 20 bots per repository. A bot here means another service's account whose login ends in `[bot]`, such as `renovate[bot]` or `dependabot[bot]`. Leave `claude[bot]` out: if that account is included, PR Steward rejects the whole list, not only that entry.